**The Anthropic SDK handles beta headers for me, so the copy we installed a while back should be fine for Claude Enterprise project tags, yes?**

You have half of it right. Project tags, the labels that classify claude.ai projects for usage and cost reports, are in beta, and every request to the project tag endpoints has to carry `ce-project-tags-2026-10-09` in the beta header. Both the SDK and the `ant` CLI attach that value without any extra code from you. The catch is the version: if you use either tool, you need its latest release, so update before you start. When you build the HTTP requests yourself, send the header on each call, reads as well as writes.